Keeping one matter's files apart from another's is handled by matter workspaces, which are off by default for in-house users, who work from practice-level context instead. With workspaces turned on, another matter's files are off limits unless `Cross-matter context` is `on`, context comes from the active matter's `matter.md`, and outputs go to this folder:

```
~/.claude/plugins/config/claude-for-legal/employment-legal/matters/<matter-slug>/
```

If no matter is active, the user is asked to run `/employment-legal:matter-workspace switch <slug>` or say `practice-level`. Claude receives these instructions from `hiring-review`, a skill in Anthropic's employment-legal plugin.